**Q: I'm an admin on a Team plan. I set up an environment for myself in Claude Code on the web, and my colleagues want it too. Must they each rebuild it?**

No. With Claude Code 2.1.277 (September 18, 2026), admins gained the ability to share a personal environment with the organization in Claude Code on the web.

That release also added two sections to the environment picker, Personal and Organization, so the two kinds of environment are listed separately. The sections were added on Team and Enterprise plans. Sharing a personal environment with the organization is something admins can do, which fits your role.